Running GitHub Actions locally calls for Docker, and testing calls for an Anthropic API key. Together with the Bun runtime and act, these make up the four things a contributor should have before changing Claude Code Action. Of the four, act is the one that arrives without a manual install, since the test script in the project sets it up automatically. The list appears under Prerequisites in the contributing guide of anthropics/claude-code-action on GitHub.